# Walkthrough: a multiple-choice question about an image

An agency runs an image quiz for another company using the Claude Messages API, `POST /v1/messages`.

Two optional headers matter here. Because the agency acts for a party other than its own organization, it sends `anthropic-user-profile-id` with the user profile ID to which the request should be attributed. It also sends `anthropic-version`, the string that says which version of the Claude API to use.

The body's `messages` array holds the conversation so far, as objects with `role` and `content`, up to a limit of 100,000 per request:

```json
[
  {
    "role": "user",
    "content": [
      {"type": "image", "source": {"type": "url", "url": "https://example.com/flag.png"}},
      {"type": "text", "text": "Which color is on top? (A) Red (B) Blue (C) Green"}
    ]
  },
  {"role": "assistant", "content": "The best answer is ("}
]
```

The image block uses a `url` source. The alternatives are a `file` source with a `file_id`, or a `base64` source with `data` and a `media_type` of `image/jpeg`, `image/png`, `image/gif` or `image/webp`.

Had the picture and the question been sent as two `user` messages in a row, the API would have combined them into a single turn. Claude models are trained on alternating `user` and `assistant` turns, and consecutive turns of one role are merged.

The closing `assistant` message is a prefill. The response continues directly after `(`, which fixes how the answer opens. This works only on models that support prefill. On the others, a request that ends in a partial `assistant` response gets a 400 error, so the agency drops that last message for them.